**My latest change cut our Claude API bill nicely, though the eval pass rate went down. That still counts as a win, right?**

It doesn't. If a cost change saves money by giving up accuracy, it isn't an optimization, and you should revert it. Claude API spend is judged as cost per completed task, not cost per token: a failed attempt still bills its tokens, then the retry, then whatever the failure costs downstream. Before acting, repeat trials so you know that the drop is real and not a swing on one case. Once it holds up, roll the change back and write down why it was rejected, along with the pass rate and cost per task you measured.